A developer at a logistics company is building a weekly email that shows how much the engineering team used Claude Code. She looks for a start date and an end date so that one call can cover Monday through Friday.

The Claude Code Analytics API, part of the Admin API on the Claude API, works one day at a time. Its endpoint `/v1/organizations/usage_report/claude_code` has a single required parameter, `starting_at`, a string containing a UTC date written as YYYY-MM-DD. Despite the name, it does not open a range: the response holds metrics for that date alone. For a five-day report, she sends five requests with different dates, plus any follow-up pages, and combines the results.

```bash
curl "https://api.anthropic.com/v1/organizations/usage_report/claude_code?\
starting_at=2025-09-08" \
  -H "anthropic-version: 2026-10-21" \
  -H "x-api-key: $ANTHROPIC_ADMIN_KEY"
```

Here `ANTHROPIC_ADMIN_KEY` holds a Console Admin API key.